**Q: I haven't connected anything yet. I gather exporting a spreadsheet is a normal way to use the ad-manager skill in Anthropic's Small Business plugin, not a second-best option?**

That's correct. The ad-manager skill calls CSV export the common path and tells Claude to treat it as the default, not the fallback. For Google Ads, go to Campaigns, set the date range to last 30 days, click the download icon and choose CSV. For TikTok, open Ads Manager, go to the Campaign tab, choose Export and use the last 30 days. When your question is about trend rather than this month, Claude is told to ask for 90 days too and to explain why: "30 days tells us where we are, 90 tells us which way it's moving."